Four vocabulary words at most, explained through visuals or gestures, is the limit for a kindergarten-to-second-grade social studies lesson. Children at this level hear background content read aloud or talk it through as a class instead of reading it alone. They work with oral histories, artifacts, illustrations and photographs rather than dense text, and they talk over each analysis question before writing. These rules make up the K–2 grade band in `k12-lesson-plan-creation`, an Anthropic agent skill from the anthropics/k12-teacher-skills GitHub repository.